Claude's progress updates answer two symptoms in an agent app. One is an interface that goes quiet during long runs of tool calls, which makes the task look stalled. The other is notes between tool calls that stopped showing as text after a switch of models. Progress updates are the short notes that supported models, such as `claude-mythos-5-2`, write between those calls. On the Messages API, an app shows them by setting `thinking.display` to `"updates"` and sending the `thinking-display-updates-2026-08-18` beta.